Mei runs engineering for a small customer-support vendor. Her product plan touches chat bots, team messaging, phone and video, and before committing to a library she wants to know which parts of Zoom it has ready-made clients for.

For Zoom Rivet, the rivet-sdk skill in the partner-built Zoom plugin (anthropics/knowledge-work-plugins) lists these module clients: `ChatbotClient`, `TeamChatClient`, `Meetings*Client`, `Users*Client`, `Phone*Client` and `VideoSdkClient`. A module client is a single object that combines token handling, a webhook receiver and typed REST wrappers. Three of the names carry an asterisk where the middle of the class name is filled in; the skill's examples include `MeetingsS2SAuthClient` and `UsersS2SAuthClient`.

Mei can map her plan onto the list: `ChatbotClient` for bots, `TeamChatClient` for messaging, `Phone*Client` for phone, and `VideoSdkClient` for video.